A backend developer named Tomasz has been told that several of his company's compliance checks are failing and that some trace back to his repository. He needs to find out which checks failed, what each one needs, and how to change the code, preferably in one sitting.

The Vanta plugin for Claude covers those three steps directly from a Claude session. It can list failing compliance tests. It can get test-specific remediation context, meaning the information relevant to fixing one particular test. And it can fix failing tests with code changes. The plugin does this by connecting Claude to Vanta's security and compliance platform through the Vanta MCP server.

With the plugin installed, Tomasz can begin with "Show all my most important failing tests" and continue with "Draft a PR to fix my infrastructure misconfigurations within this repo", where PR means pull request.